A furniture maker's organization has customer-managed encryption keys (CMEK) in place. One of its developers writes a job to rotate a stored warehouse-system login that Claude uses from Slack, and each attempt ends in `400` however the request is formatted.

The Claude Tag API (beta, for Claude Enterprise organizations only) returns `cmek_operation_unsupported` here, with one of two messages, where braces mark a varying part:

```text
{field}: entries cannot be added through this API for an organization that uses customer-managed encryption keys
```

```text
this API stores no {credential or domain} for an organization that uses customer-managed encryption keys
```

Because the organization uses CMEK, this API won't let it add repositories or plugins to a Bundle, and it won't let it add or update credentials or domain entries. Reformatting doesn't address that cause. The next step is to ask the Anthropic account team what the organization can change.